**The Runs on menu and WSL distributions**

In Claude Code Desktop on Windows, the **Runs on** menu is where a WSL 2 distribution is chosen when the prompt box is in the middle of the window. It is the second control under the box. After starting a new session in the Code tab, open **Runs on**, then the **Other machines** submenu, and pick an installed distribution. When **Runs on** is hidden, the folder menu (the first control) offers the distributions under **Environments > Other machines**.